**`claude plugin init` stopped with `Plugins from ~/.claude/skills/ are blocked by your organization's managed settings`. I'm not using a marketplace at all, so why does it mention marketplace settings?**

Claude Code's marketplace policy has a source called `skills-dir`, which stands for plugins that Claude Code loads from your `~/.claude/skills/` directory. That is why the message names `strictKnownMarketplaces or blockedMarketplaces`. You can see the same refusal from `claude plugin enable`.

The change has to come from your administrator, in managed settings. They either add this entry to the `strictKnownMarketplaces` allowlist or remove it from the `blockedMarketplaces` blocklist:

```json
{"source":"skills-dir"}
```

Send your administrator the message and ask them to make the change it names.